**Questions and answers on format, accuracy and complex tasks**

These answers follow Anthropic's "Best practices for prompt engineering for 2026", dated November 10, 2025.

**How can a specific output format be obtained?**
Anthropic names three methods: examples, explicit format instructions and prefilling, which controls the start of the response. When the format is inconsistent, the guide recommends few-shot examples (examples included in the prompt) or prefilling.

**What removes an unwanted introduction?**
Either prefilling or a plain request does it, such as "Skip the preamble and get straight to the answer."

**What guards against invented information?**
To prevent hallucinations, tell the AI explicitly that it may say "I don't know" when it is uncertain.

**Which technique suits reasoning?**
Step-by-step reasoning calls for extended thinking (Claude 4.x), a feature that automates structured reasoning, or for chain of thought, in which the prompt asks the model to think in steps. When the reasoning has to be transparent, the guide points to chain of thought with structured output, for example with tags that separate the reasoning from the final answer.

**What should be done with a complex, multi-stage task?**
Use prompt chaining, a sequence of separate prompts in which each output feeds the next. Anthropic gives the same advice when a task is too complex and results are unreliable, adding that each prompt should do one thing well.

**Is splitting still worthwhile now that Claude 4.x has improved context awareness?**
Yes, according to Anthropic, and the reason is not context limits. The guide says a focused task with clear boundaries consistently yields higher quality than a single prompt pursuing several objectives.